Telling a Default Workspace API key apart from an all-workspaces key can't be done from `workspace_id` on version `2023-06-01` of the Anthropic Admin API, because both report `null` there. On `2026-10-21` the two look different: one carries a real workspace ID, while the all-workspaces key is marked `{"type": "organization"}` with no `workspace_id`. That distinction lives in the `scope` field, which replaces the old one.